Join failures in Zoom Cobrowse often follow when the agent flow begins while no customer session is active yet. The sequence recommended to avoid them puts the customer first: obtain a customer JWT (JSON Web Token), start the session, and let the PIN be generated on the customer side (`pincode_updated`). Only then does the agent obtain an agent JWT and join using that PIN. The Zoom plugin's Cobrowse 5-Minute Preflight Runbook lists this under "Confirm Session Order."